The house rules of a coworking space fit on one page but cover guests, meeting rooms and printing. To get a separate reference for each topic, the developer sends the page to Claude as three entries with the same link, and the source list in the member app now shows duplicates.

A single `search_result` block on the Claude Messages API can carry all three passages. It has one `source` and one `title`, and its `content` array holds several text blocks:

```json
{
  "type": "search_result",
  "source": "https://example.com/house-rules",
  "title": "House Rules",
  "content": [
    {"type": "text", "text": "Guests: Each member may bring two guests per day."},
    {"type": "text", "text": "Rooms: Meeting rooms are booked by the hour."},
    {"type": "text", "text": "Printing: The plan includes 50 pages per month."}
  ],
  "citations": {"enabled": true}
}
```

Each passage can be cited separately. A citation of the printing rule has `start_block_index` 2 and `end_block_index` 3, while its `source` and `title` name the one page. Without the `citations` setting, citations stay disabled.